**The memory tool's role when tool results get cleared**

The memory tool gives Claude memory files to write to and consult later. Paired with context editing, the Claude API beta feature that clears content such as old tool results, it preserves details that would vanish with those results. Claude writes the details down first and looks them up after the clearing. The pairing suits long workflows that would exceed the context window. During edits to many files, for instance, Claude can maintain a summary of the changes it has completed.